**Using `document_index` as a key into your own document list (Python)**

`document_index` tells which of the documents in a Claude Messages API request a citation refers to, with the first document numbered 0. Its companion `document_title` gives that document's title. Both fields are present whether the citation type is `char_location` (plain text), `page_location` (PDF) or `content_block_location` (custom content), so the lookup needs no branching on type.

```python
# documents: your records, in the order they were sent to Claude
record = documents[citation["document_index"]]
label = citation["document_title"]
```